Compliance Check is the last of six uses named in the Claude marketplace listing for the Financial Advisors plugin. It matches the plugin's stated task of running compliance checks. The example prompt given for it reads "Review this client email for compliance issues before I send it." In that example the item under review is an email to a client, and the review takes place before sending.